**Study notes: the model, and the checks outside it**

**Three components.** Anthropic's enterprise guide to securing coding agents describes the defense of an AI agent in three parts. The model is probabilistic. The environment around it sets a hard ceiling. External checks cover the inputs coming in and the actions going out. The guide says risks like prompt injection and privilege abuse must be mitigated with layered controls such as checked permissions and bounded environments.

**Inside the model: refusal.** A harmful request meets the model first, which makes the model the first check. When a buyer asks whether the model refuses when it should, the guide wants to hear that refusal is trained into the weights and that rates are published. "Our system prompt instructs the model to decline" is its example of a weak reply.

**Outside the model: inspection.** A model can be tricked or can use bad judgment, and external checks can catch those cases. A provider answers well when actions are automatically inspected before they run, through static analysis of commands, a separate evaluator model, and prompt injection probes. "The model is very capable" is the weak reply.

**What the layers defend against.** The guide names four agentic risks:

- leaked credentials and privilege abuse;
- unvetted dependencies and extensions;
- data exfiltration;
- prompt injection.

**Prompt injection in particular.** The guide sets prompt injection beside insider risk, as the form that risk takes with an agent. Organizations handle insider risk today with social engineering awareness training, verification and reporting paths. With an agent, the check moves to the tool call and the network boundary.